A legal-research app delegates long searches to helper agents. Its developer, Noor, wants users to watch each helper's writing appear piece by piece, so that the screen does not look idle while the work goes on.

The `forwardSubagentText` option of the Claude Agent SDK for TypeScript fits this goal. Version 0.2.119 added it to stream subagent text deltas to SDK consumers. A subagent is a helper agent that is handed part of the work, a text delta is an incremental piece of text, and the SDK consumer here is Noor's application.

She upgrades to 0.2.119 or later and turns on `forwardSubagentText` in her options. Her app then receives the subagents' text deltas as a stream and appends them to a live panel on the screen.